**Credential is right, customer is Linked, still `user_profile_not_billable`. What's left?**

In linked billing on the Claude API (beta), which bills requests to a customer's Claude organization, this `403` has a final possible cause that only Anthropic can see. It comes after three others: the request's credential, operator-only authentication being turned off, and the customer organization's eligibility or billing setup.

Once those are ruled out, take the ID of a refused request and send it to Anthropic support (https://support.claude.com/en/articles/9015913-how-to-get-support), or to your Anthropic account team if you have one. The ID is in the `request-id` response header on `/v1/messages` and in `x-request-id` on `/v1/chat/completions`.